Hannah administers Claude for a consulting firm. Over time she has set small spending caps for various people and teams, and she wants to be sure none of them cuts a consultant off once the Standard and Premium seats are replaced.

Before the Claude Enterprise seat migration, she should go to Organization settings → Usage and work through three kinds of limits:

1. Review the limits under Spend limits by user, and raise any that won't cover a user's full usage.
2. Review group spend limits at the same time, because they also stay in place and apply to all usage.
3. Check the spend limit for the usage-based seat type, if one has been set.

An individual cap that counted only usage credits on the old seats will count all of that person's usage afterward.